At the moment your tools run, two things aren't in `messages` yet in Anthropic's Python loop for async tools (Claude Messages API): the response that requested the tools, and the final results just gathered from slow calls. A bug in one tool that ends the loop discards both. Catch errors for each call separately, so that the remaining calls still get their answers, and report the error's type and message under that call's `tool_use_id` with `"status": "failed"`:

```python
{"type": "tool_result", "tool_use_id": call.id, "content": f"{type(error).__name__}: {error}", "status": "failed"}
```